So here's my situation: my Claude Managed Agents session on Amazon Bedrock uses an `s3_mount`, I sent a message, the call succeeded, and then the sandbox never came up. Should I resend the message?

Don't resend it. In a session that has an `s3_mount` or `s3_object` resource, Send Events (`POST /anthropic/v1/sessions/{session_id}/events`) does not wait for the sandbox, and the request still succeeds if the sandbox does not start. That explains the success you saw. Messages the session accepted are kept even when the sandbox fails to start, so they should not be sent a second time.

A successful response in this kind of session therefore doesn't tell you that the sandbox is running. Check the `session.error` events, which report problems such as a failed mount or copy.